**Claude apps gateway exits at boot, Postgres connection timeout, database is RDS. What's wrong?**

A timeout at this point is a network problem between the gateway and its Amazon RDS for PostgreSQL instance. On AWS there are two causes. The database's security group may not admit the gateway's security group on port 5432, or the gateway service may be running outside the database's VPC.

Add a rule on the database's security group that allows 5432 from the gateway's security group, and run the service in the same VPC as the DB subnet group. A Postgres TLS certificate verification error at boot is a separate failure, caused by the image not trusting the RDS CA bundle.